**How a $25 limit is written on a Managed Agents deployment**

A limit of $25 is written as `"2500"`, because Managed Agents budget amounts are in cents and are given as strings. By the same rule, `"500"` is $5. In Anthropic's example deployment from the beta Claude API endpoint Unpause Deployment, the amount sits beside `"currency": "USD"` inside `max_list_cost`, giving `{"type": "limit", "max_list_cost": {"amount": "2500", "currency": "USD"}}`. This object is the value of the deployment's `budget` field.